**The closing message in the canva-creator example**

The final message in the canva-creator skill's worked example, from Anthropic's small-business plugin, tells the owner that the campaign is staged in HubSpot and gives the link to it. Claude then explains how publishing works and invites last changes: "Posts will publish automatically on schedule. You can cancel or edit any post in HubSpot before it goes out. Anything to change before we're done?"